**Python: four client classes, which header does each use?**

*Our monorepo has `Anthropic`, `AnthropicAWS`, `AnthropicFoundry`, and `AnthropicBedrockMantle` scattered around. After bumping `anthropic` to 2.0.0, who sends what?*

In the Anthropic Python SDK for Claude API version `2026-10-21`, they fall into three groups.

- **Changed to `Authorization: Bearer <key>`:** the `api_key` argument and the `ANTHROPIC_API_KEY` environment variable of `Anthropic` and `AsyncAnthropic`, along with `api_key` and `ANTHROPIC_AWS_API_KEY` of `AnthropicAWS`. `Authorization` is the header that `auth_token` already uses.
- **Still on the old header:** `AnthropicFoundry` continues to send its key as `x-api-key`.
- **Already there:** `AnthropicBedrockMantle` sent a bearer token before this release.

A proxy, middleware, or test stub that reads `X-Api-Key` therefore needs attention only for traffic from the first group.